A bike shop owner set up a job that runs every morning and reports on parts availability. The reports keep missing one supplier's page, and she never sees a permission request, even while sitting at her computer.

When a Cowork scheduled task starts on its schedule, Claude can't ask about a link, whether or not you're present. Unless the task runs in **Skip all approvals** mode, Claude doesn't fetch a link that needs approval and continues without the page.

The fix is to add the supplier page's full address to the task's prompt, meaning the task's own instructions.

This applies to tasks running on your computer in the latest version of Claude Desktop. Earlier versions and cloud tasks can differ, and where an organization deploys Claude Desktop with its own model provider, admin settings decide what Claude can fetch.